**When a Managed Agents agent gets the per-model default effort**

A newly created agent in Claude Managed Agents (beta) whose model config object names no effort level receives the default belonging to its model. An existing agent is treated another way: an update that sends no level keeps whatever was stored earlier, so an agent created with `"high"` stays at `"high"`. Both rules concern the `effort` field inside `model`, which controls how hard Claude works on each inference call and is first set through Create Agent, `POST /v1/agents`.